A cost-motivated model upgrade on the Claude API is still a migration, even when the visible edit is only the model string. It involves three pieces of work. First, handle the breaking changes of the new model. Second, re-run the prompt audit, the review of prompts, skills and tool descriptions. Third, re-sweep effort, which means testing effort settings against the eval again, starting from the new model's default level.